# How to show Claude Code's times in another time zone

Suppose you work on a machine whose system clock is set to one zone, but you want Claude Code's interface times to match your colleagues in Dublin. Two settings work together: `timeZone` chooses the zone and `timeFormat` chooses how the time is written.

**1. Check your version.** Both keys require Claude Code v2.1.257 or later.

**2. Open a settings file.** You won't find `timeZone` in `/config`, because that menu has no row for it. Any of the four scopes accepts the key: user (`~/.claude/settings.json`), project (`.claude/settings.json`), local (`.claude/settings.local.json`), or the managed settings that an organization deploys.

**3. Add an IANA time zone name.** Names look like `"UTC"` or `"Europe/Dublin"`.

```json
{
  "timeZone": "Europe/Dublin"
}
```

Spell the name carefully. Claude Code falls back to the system time zone when it doesn't recognize the name, which is also what happens when the key is left unset, as it is by default.

**4. Pick a clock style.** The zone applies to the times that `timeFormat` governs, such as the transcript viewer's timestamps and the `done 6:05 PM` ending of the turn duration message. Run `/config`, go to **Time format**, and choose a preset, or put `timeFormat` in any of the same settings files. `"12-hour"` and `"24-hour"` give those clocks. `"auto"`, the default, is equal to unset: each time keeps its built-in format, which on the turn duration message follows your locale.

**5. Avoid `"24-hour-utc"` for this goal.** That preset always prints UTC with a trailing `Z`, for example `18:05Z`, and Claude Code ignores `timeZone` while it is selected.